**A lead landed with someone I didn't expect, and I'm new to being a LeanData admin. Is there a way to just ask Claude why that happened?**

With the LeanData MCP, there is. This Claude marketplace plugin connects Claude to LeanData Orchestration and Scheduling, and it lets admins find out what happened to a record. You can ask for an explanation of how the record was routed, trace its history, and confirm that a notification or meeting happened. The listing's example of this kind of question is "Why did the jane.doe@acme.com lead go to Alex?"